**Case study: an infrastructure agent on Claude Fable 5.1 that tried to show commands in its progress updates**

An operations team built an agent on the Claude API with Claude Fable 5.1. They turned on thinking `display: "updates"` with the `thinking-display-updates-2026-08-18` beta so operators could read progress updates, the notes Claude writes before tool calls. Their plan was for operators to copy shell commands from those updates while the turn was still running.

The plan could not work, because the text in an update block is a summary of Claude's note. It is normally a sentence or two, though nothing should depend on that length. For exact text such as code, the right mechanism is a tool that sends the user a message. The team defined one, named `message_operator`, and displayed its input verbatim:

```json
{
  "type": "tool_use",
  "id": "toolu_01A09q90qw90lq917835lq9",
  "name": "message_operator",
  "input": { "text": "systemctl restart nginx" }
}
```

Two further corrections came out of the review.

One engineer had assumed that Claude itself would see only the summary on later requests. In fact, an update block that is sent back to the API gives Claude the whole note, so the team kept those blocks in the conversation.

The cost report had been estimating update tokens from the visible text and filing them under thinking. Both steps were wrong. A note counts toward `usage.output_tokens` at its full length, however short the summary looks, and it forms no part of `thinking_tokens`. The report now reads `usage.output_tokens` directly.